"Chat and Cowork unified" is the Claude Enterprise setting that grants unified Claude, and it can be limited to a pilot group during the security review, where the security team can accept the risk. The admin moves everyone outside the pilot, except Owners and Admins, to a custom role that keeps their current access but not "Chat and Cowork unified". Next the admin gives it to the pilot role, then turns it on in Organization settings > Capabilities. Pilot members who are removed later keep their moved chats as read-only.